Someone planning a family vacation asks for a week in Acadia, then realizes mid-answer that she meant Yellowstone. She wants the agent to actually quit working, not merely have the page hide its output.

In the road trip planner quickstart from anthropics/claude-quickstarts, Stop is a real API verb. The button POSTs a `user.interrupt` event to the Claude Managed Agents session, the server-side conversation behind the chat. The route that sends it is `src/app/api/interrupt/route.ts`.

The agent then winds down. The session follows with a `session.status_idle` event on the stream that the browser already has open, and that event is what flips the UI back to ready. The interface therefore takes its cue from the session's own status before showing itself as ready for the corrected request.